`client.beta.sessions.create()` makes a new session for a Claude Managed Agents (beta) agent in the Python SDK. A session is the stateful resource that stores history and exchanges events with your client. The `agent` argument takes a reference with a type, ID and version, and `environment_id` takes the ID of an environment:

```python
session = client.beta.sessions.create(
    agent={"type": "agent", "id": agent.id, "version": agent.version},
    environment_id=environment.id,
)
```

Here `agent` is the object returned by `client.beta.agents.create()`.